**Why does the plan want to create an agent from my notes file?** *I ran `ant apply notes.md` by accident. Running it on the whole directory never touched that file.*

Naming the file changed how it was handled. `ant apply`, the `ant` CLI command that syncs Claude API resources with your repository, infers a file's kind from a top-level `type` field, its directory, or its name. During a directory walk, files with no inferable kind, such as READMEs and CI configuration, are skipped.

Put one of those files on the command line and it is no longer skipped. A Markdown file with no inferable kind is treated as an agent, while a YAML or JSON file with no inferable kind is an error. At an interactive terminal, answer `n` at the approval prompt to decline the plan.